**When Claude Code needs a workspace ID for Claude Models on Google Cloud (Anthropic managed)**

A workspace ID can be omitted for Claude Models on Google Cloud (Anthropic managed) only when Claude Code is at v2.1.307 or later and the endpoint has been overridden with `ANTHROPIC_GOOGLE_CLOUD_BASE_URL`. On an earlier version, or with no base URL set, the ID must be supplied, and the variable that carries it is `ANTHROPIC_GOOGLE_CLOUD_WORKSPACE_ID`. It can live under the `env` key of `settings.json`, shown here with a placeholder.

```json
{
  "env": {
    "ANTHROPIC_GOOGLE_CLOUD_WORKSPACE_ID": "your-workspace-id"
  }
}
```